Must a leftover fast mode header be deleted before switching from Claude Opus 5.5 to Claude Fable 5.2? On the Claude API, no: requests that still send it continue to succeed. Deleting it is also safe, since Claude Fable 5.2 doesn't need a beta header for fast mode. The header in question is `fast-mode-2026-02-01`.